**My own Claude Code skill failed with "Shell command failed for pattern". I believed that error was specific to `/security-review`. And is "permission check failed for pattern" the same thing?**

The first error isn't specific to `/security-review`. Claude Code shows `Shell command failed for pattern "..."` for any skill that injects dynamic context, meaning a shell command written in the skill file as `` !`<command>` ``. A failed injected command aborts that skill's invocation.

The second message is related but fires at a different point. `Shell command permission check failed for pattern "..."` appears before the command runs at all, because the command's permission check didn't allow it. Which permission results abort the skill depends on the permission mode, and `allowed-tools` can pre-approve a command in some cases.